**Where new memory from a Claude project is saved**

A Claude project stores the new memory created while a user works in it. That memory isn't always confined to the project, though. If the user has memory turned on, Claude can also reference it in chats outside of projects. The exception is a project whose "Use account memory" setting, found under Memory on the project's page, has been turned off, which keeps its memory fully separate.